To set a spend limit through the Claude API, or to see which spend limits an organization has, a caller uses one shared path in the beta Spend Limits endpoints. Setting a limit takes the `POST` method, while listing the organization's limits takes `GET`. In both cases the request goes to `/v1/organizations/spend_limits`, with no limit ID in the path.

```
# set a spend limit
POST /v1/organizations/spend_limits

# list the organization's spend limits
GET /v1/organizations/spend_limits
```